**Recognizing a Message Batch object**

A JSON body with `"type": "message_batch"` describes a Message Batch in the Claude API. In the sample success response, five timestamp fields appear beside it: `created_at`, `ended_at`, `expires_at`, `archived_at` and `cancel_initiated_at`. The remaining fields are `id`, `processing_status`, `request_counts` and `results_url`. This is the example shown for HTTP 200 on `GET /v1/messages/batches/{message_batch_id}`, the beta-reference endpoint Retrieve a Message Batch.